Kenji's MCP server for a design studio turns away every token, even freshly issued ones. He decodes one and sees that its `aud` field holds an identifier made up by his identity provider rather than his server's address.

The `aud` claim is the token's audience, meaning the server it was issued for. The MCP authorization example servers for protocol version 2026-07-28 expect the audience to be the MCP server's URL, `http://localhost:3000/mcp`. When the authorization server puts its own identifier in `aud`, the expected audience must be changed to that identifier. It is the `audience` option in TypeScript and Python, and `ValidAudience` in C#. In TypeScript, Kenji replaces the value on this line:

```typescript
audience: MCP_SERVER_URL.href,
```

The identifier must belong to this MCP server only, and the server's URL remains the `resource` in its Protected Resource Metadata.